A floor of 2 replicas, a ceiling of 10 and a CPU `averageUtilization` target of 70 define how the Deployment named in `scaleTargetRef` scales automatically in this manifest:

```yaml
apiVersion: autoscaling/v2
kind: HorizontalPodAutoscaler
metadata:
  name: api-hpa
spec:
  scaleTargetRef:
    apiVersion: apps/v1
    kind: Deployment
    name: api
  minReplicas: 2
  maxReplicas: 10
  metrics:
    - type: Resource
      resource:
        name: cpu
        target:
          type: Utilization
          averageUtilization: 70
```

The resource is an `autoscaling/v2` HorizontalPodAutoscaler called `api-hpa`. It serves as the autoscaling sample in the Kubernetes Operations example skill, part of the enterprise-devops sample plugin from plugin-dev in anthropics/claude-plugins-official.